Giving Claude the full context of a user's "second brain" is the stated purpose of connecting a Mem knowledge base. The product behind that promise, Mem, appears in the Claude Marketplace. Its listing there sums it up in one line: "The AI notebook for everything on your mind."